**An anti-overplanning prompt for Claude Fable 5, annotated sentence by sentence**

Ambiguous requests are a strength of Claude Fable 5. Given a complex, multithreaded request and asked to determine next steps, it improves on Claude Opus 4.8, just as it does in first-shot correctness on complex problems that are well specified. Ambiguity can still lead Claude Fable 5 to overplan, and this prompt counters that:

```text
When you have enough information to act, act. Do not re-derive facts already established in the conversation, re-litigate a decision the user has already made, or narrate options you will not pursue in user-facing messages. If you are weighing a choice, give a recommendation, not an exhaustive survey. This does not apply to thinking blocks.
```

**Sentence one** sets the threshold for moving on: sufficient information.

**Sentence two** bans three habits. Suppose a user has already picked a database and confirmed the table layout. The model should not work out the layout again, should not reopen the database choice, and should not describe to the user alternatives that it has no plan to follow.

**Sentence three** covers real decisions. The user should get a recommendation in place of a full catalog of possibilities.

**Sentence four** limits the scope. Thinking blocks, which carry the model's reasoning as distinct from its reply, are exempt from all of these restrictions.

The exemption sits alongside how thinking works on Claude Fable 5 and on Claude Mythos 5, which share the same prompting and scaffolding guidance. Both models support adaptive thinking only, both return thinking output in summarized form only, and neither offers extended thinking budgets. A developer therefore has no thinking budget to shrink as a way of curbing planning on either model.